# Two engineers discuss a conversation that has grown too large

Priya and Tomás maintain a research agent that calls the Claude Messages API with Message Threads, the beta enabled by the `message-threads-2026-08-12` header, in which the server holds the conversation and each continue request sends only new messages.

**Tomás:** The loop is sixty turns deep. How big is the context now?

**Priya:** Threads don't support token counting, so we can't ask through the thread. We count our local history instead: every message, along with `system` and `tools`.

**Tomás:** Suppose it's too big. Can I set the `compaction` parameter on the next continue request?

**Priya:** That returns a 400. Compaction on demand isn't available when a request has `thread`. You get a 400 as well if you send a `compaction` block with the `compact-2026-09-04` beta header.

**Tomás:** Then I'll overwrite the early turns with a summary.

**Priya:** A thread is append-only, so its earlier turns can't be replaced. We write the summary in our own code and open a fresh thread with it. The summary goes in as an ordinary message, and since this is a create request, `system` and `tools` go in too.

She sketches the relevant fields:

```python
fields = {
    "system": system_prompt,
    "tools": tools,
    "messages": [{"role": "user", "content": summary_text}],
    "thread": {"type": "create"},
}
```

**Tomás:** And the turn after that?

**Priya:** A normal continue request that points `previous_message_id` at the new response's `id`, with `system` and `tools` left out.